After an Owner of a Team or Enterprise organization has switched on the organization settings for Claude's Projects feature, there is a quick way to verify the result: look for a **New project** button. Its presence confirms that Projects, a public beta in which Claude runs a thread for each task you hand it, are on. The address to visit for this is claude.ai/code/projects/browse.